Seeing Claude assign a name to a subagent in Claude Code does not by itself mean agent teams are on. With that experimental feature disabled, naming can still happen, the subagent launches as a subagent instead of a teammate, and its result comes back to Claude on completion. The name stays useful as well, because it remains the address that `SendMessage` uses to reach that subagent.